A graduate student named Tomasz runs large literature-sorting jobs from his terminal. He wanted to know whether the helper agents that his coding tool starts can launch helpers of their own, and how to switch that off.

The answer in Claude Code depends on the version. Subagents are agents that Claude spawns to do part of a task, and nesting means a subagent spawning another one. Claude Code 2.1.217 changed subagents to no longer spawn nested subagents by default, and `CLAUDE_CODE_MAX_SUBAGENT_SPAWN_DEPTH` was the variable to set for deeper nesting. Two releases later, Claude Code 2.1.219 raised the default depth from 1 to 3.

On 2.1.219, Tomasz disables nesting by setting the depth back to 1:

```bash
CLAUDE_CODE_MAX_SUBAGENT_SPAWN_DEPTH=1
```

Without that setting, subagents on 2.1.219 can nest up to depth 3.